**Unified Claude and earlier conversations**

Unified Claude gives users of Claude Desktop on third-party platforms (3P) one **Claude** tab for quick chats and longer agentic tasks, and it preserves existing history. Users keep the chats and the tasks they had earlier. The sidebar shows both kinds together, so a past chat and a past task are found in the same list.